Beta headers that cause server-side tool injection are the one exception to how the Claude API's preserved-thinking prefix check treats request headers. That check confirms that the prefix before a replayed `thinking` block is unchanged, and headers are normally outside that prefix. A beta that makes the API inject a tool, such as code execution or the web-search fallback, alters the tool set the check sees, even though the request body is identical.